An in-house lawyer has spent an hour hunting for subscription links on several state and European regulator sites and suspects she is missing something obvious. The Regulatory Source Catalog for the reg-feed-watcher skill, in the regulatory-legal plugin of Anthropic's claude-for-legal repository, confirms that several have none. Ireland's DPC has no RSS, though the catalog calls it critical for GDPR enforcement. The California Privacy Protection Agency (CPPA) offers an email list only, with no RSS located. NYDFS and Germany's BfDI are HTML only. The attorneys general of New York, Illinois, Colorado, Connecticut, Virginia and Massachusetts publish press-release HTML pages without RSS. For these, the catalog's options are web-page change detection (not currently built in), email forwarding through a Gmail/Outlook MCP integration, or the "manual entry" path. Its URLs were verified as of May 2026.